While reviewing storage for a tutoring app built on Claude, a cloud engineer spots an Allow statement whose principal is an AWS service. She wants to know what may write into the customer-held bucket this way.

The statement is `S3DeliversInventoryReports`, in the bucket policy of the Enterprise Frontier Safeguards (EFS) CloudFormation template. The bucket produces daily inventory reports, and S3 itself delivers them. The statement allows the service `s3.amazonaws.com` one action, `s3:PutObject`, under `inventory/` and `safeguards-data/inventory/`, on these conditions:

```yaml
Condition:
  StringEquals:
    aws:SourceAccount:
      Ref: AWS::AccountId
    s3:x-amz-acl: bucket-owner-full-control
  ArnLike:
    aws:SourceArn: {"Fn::Sub": "${RetentionBucket.Arn}"}
```

All three must hold. The request has to originate from the bucket's own account, its source ARN has to be this bucket, and its ACL value has to be `bucket-owner-full-control`. A delivery on behalf of another account or bucket gets nothing from this statement. She should leave it as deployed.